# Memo: What an Allow Entry in Claude Tag Does and Doesn't Guarantee

**To:** new administrators of our Claude Tag Bundles
**Applies to:** the Claude Tag API (beta, Claude Enterprise organizations)

An allow entry is a domain entry whose `action` is `{"type": "allow"}`. Its effect can be narrower or looser than its host name suggests. Consider this one:

```json
{
  "match": {"hosts": ["crm.example.com"], "methods": ["GET", "PATCH"]},
  "action": {"type": "allow"}
}
```

**The host alone is not enough.** A request matches only when it fits something in each of `hosts`, `ports`, `methods` and `path_patterns`. One item per list suffices, so `GET` and `PATCH` both qualify, while a `PUT` to the same host does not match.

**Writes are never implied.** Had `methods` been omitted, the entry would cover `GET`, `HEAD` and `OPTIONS` only. A block entry with the field omitted covers every method instead. The accepted values are `GET`, `HEAD`, `POST`, `PUT`, `PATCH`, `DELETE` and `OPTIONS`, and `null` selects every method.

**The method list is not an absolute ceiling.** Listing methods in an allow entry that names the host is the right way to admit only those methods. Even so, a `DELETE` to `crm.example.com` goes through when a credential or a second allow entry matches it. Review those before calling the host restricted.

**Some destinations stay closed.** Where Anthropic hosts the environment, no allow entry gives Claude HTTPS on a port besides 443, a non-HTTP protocol such as SSH, or a private network address.

**A further condition may be attached.** When reading an existing entry, look at `match.condition`. A value other than `null` is a Common Expression Language (CEL) condition on the request, which the API returns but cannot set.